**Two Directions: Claude Inside Salesforce, Salesforce Inside Claude**

Anthropic's Salesforce case study describes integrations that run in opposite directions, and it helps to compare them.

**Claude inside Salesforce's products.** In Agentforce Vibes, Salesforce's own development environment, Claude is the default coding model. For Agentforce 360, Salesforce named Claude a preferred model in October 2025, and also named it the first model fully contained inside Salesforce's trust boundary. Within that boundary, Claude traffic remains in Salesforce-managed virtual private clouds and falls under Salesforce's existing security controls. According to the case study, regulated customers in financial services, healthcare, and life sciences can run agents on Claude because of this containment.

**Salesforce inside Claude.** Claudeforce, with which the companies deepened their partnership in August 2026, moves things the other way. Salesforce's data, workflows, business logic, and governance are brought directly into Claude. The case study says this positions Claude as the preferred model for third-party AI experiences built on Headless Toolkit. That toolkit exposes the full capabilities of the Salesforce platform so that humans and agents can build, act, and deliver experiences on any surface.

**How Salesforce's CEO framed the combination.** Marc Benioff, Chair and CEO of Salesforce, said: "By fusing Claude's extraordinary reasoning with the trusted data, workflows, and governance every enterprise runs on, we're delivering a dynamic interface that thinks, reasons, and acts. This is how every business will run."